**Q: I remember being able to buy Priority Tier for the Claude Messages API. Where do I sign up, or can I just turn it on with a request parameter?**

Neither route is open to a new customer. Priority Tier, the tier whose requests are served ahead of all others, works on the Messages API only for organizations holding a Priority Tier commitment, and Anthropic doesn't sell those anymore. Service tiers as a whole are marked legacy.

The `service_tier` parameter doesn't grant access. Its default value, `"auto"`, uses Priority Tier capacity if you have some available and falls back to your other capacity if not. Organizations with a commitment in place can use it through their contract end date. For guaranteed capacity now, contact sales at https://claude.com/contact-sales.